**Q: Apart from caching, any other reasons MCP sessions were removed outright instead of turned off by default?**

SEP-2567 (created 2026-03-11), the Model Context Protocol proposal titled "Sessionless MCP via Explicit State Handles", gives two more. The first concerns design influence: when the spec offers session-scoped state, server authors use it for workflows that explicit IDs would serve better. An explicit ID, or state handle, is an identifier such as a `basket_id` that the server returns from a tool and the model passes to later calls. The second concerns implementation surface. Each protocol concept must be implemented by SDK authors, documented, and learned by new users, so having fewer primitives reduces that work.